Leftovers from a failed setup Job can show up after the Secrets of a compromised Claude Enterprise MCP tunnel are deleted on Helm. One command clears the Job and its objects by matching on the name field:

```bash
kubectl delete job,sa,role,rolebinding,netpol -n mcp-tunnel \
  --field-selector metadata.name=mcp-tunnel-setup
```

When an object survives and you deploy with Argo CD, open it with a tool such as `kubectl edit` and take out the finalizer named `argocd.argoproj.io/hook-finalizer`.